**Q: ID token from a Claude sign-in: one-time thing, or can I get fresh ones later?**

You can get fresh ones if the app asks for offline access. In signing in with Claude, which is a Beta Service, a sign-in ends with your app receiving a signed ID token containing the details the user approved. Offline access is what you request when you want new ID tokens after that initial sign-in.

A typical reason is confirming that the user's access hasn't ended since they logged in. Be aware of the side effect: a sign-in that includes offline access creates a sign-in connection, and both you and the user are able to end it.